About 2 percentage points is the threshold below which a stage of a trial forecast loses its separate treatment in a condensed report part. Claude gathers all stages and subsections that shift the estimate by less than that under a single title, "Stages that are not drivers", limited to 3 to 5 bullets overall. Each stage receives one sentence that states its value and its swing. The rule is step 2 of `condense_part.md` in the Clinical Trial Forecast skill, found in Anthropic's anthropics/life-sciences repository.